To keep a spreadsheet cleanup transparent and auditable, Claude can leave the original cells alone and place a formula in a helper column next to them. `=UPPER(C2)`, `=TRIM(A2)`, `=DATEVALUE(D2)` and `=VALUE(SUBSTITUTE(B2,"$",""))` are examples of such formulas. Whenever one can express the cleaned result, it is preferred to calculating a value in Python and writing over the data. The preference comes from clean-data-xls, a skill in the financial-analysis plugin of anthropics/financial-services.